**Which tasks justify giving Claude almost no choice in an Agent Skill?**

*I'm experienced with prompts and usually leave room for judgment. Where's the exception?*

Tight control, called low freedom, fits when operations are fragile and error-prone, when consistency is critical, or when a specific sequence must be followed. In those cases the Skill should supply a specific script with few or no parameters, along with specific guardrails and exact instructions. A database migration is the typical case:

````markdown
## Database migration

Run exactly this script:

```bash
python scripts/migrate.py --verify --backup
```

Do not modify the command or add additional flags.
````

The opening line tells Claude to run the script as given, the command is written out in full, and the closing line is the guardrail that forbids changing the command or adding flags.